**Controlling audio and video from code in a Zoom Client View meeting**

Silencing every participant in the Zoom Meeting SDK Web Client View takes one call on the `ZoomMtg` object with `muteAll: true`, while silencing a single person takes that person's `userId` plus `mute: true`; the methods are `muteAll` and `mute`. Cutting off incoming audio is handled by `stopIncomingAudio`, and flipping video into a mirror image by `mirrorVideo`. Each method has its own flag name.

```javascript
// Mute/unmute all
ZoomMtg.muteAll({ muteAll: true });

// Mute/unmute specific user
ZoomMtg.mute({ userId, mute: true });

// Stop incoming audio
ZoomMtg.stopIncomingAudio({ stop: true });

// Mirror video
ZoomMtg.mirrorVideo({ mirror: true });
```